Landing a little under the required quality does not by itself eliminate a Claude API configuration, and landing a little over does not secure it. What matters is whether the distance from the quality bar is within the noise, the gap seen when the current setup is run twice side by side. Inside that range, one more pass over the eval tasks comes before any verdict. A measured latency search reports a point estimate that remains in the range after that pass as undecided.